**Recognizing a `federation_rule_workspace_deleted` object**

A Claude API response whose `type` reads `"federation_rule_workspace_deleted"` confirms a successful request to disable a workload identity federation rule for a workspace. It arrives with status 200 and has this shape:

```json
{
  "federation_rule_id": "federation_rule_id",
  "type": "federation_rule_workspace_deleted",
  "workspace_id": "workspace_id"
}
```

The rule's tagged ID is in `federation_rule_id`, while `workspace_id` holds the tagged ID of the workspace that the delete request named. The endpoint producing this object is Remove Federation Rule Workspace.